A C# engineer at a contract-bidding assistant for construction firms is scripting a workspace change and has sketched three calls: one per storage setting, and one to switch off review.

The Claude Platform Admin API does it in one. Enterprise Frontier Safeguards (EFS) is turned on for an existing workspace by a single request that attaches the bucket and turns off Anthropic Human Review. That request names the same bucket in both storage fields, whose spelling depends on the language:

| Language | Fields |
| --- | --- |
| API names | `safeguards_storage`, `transcripts_storage` |
| Java, PHP | `safeguardsStorage`, `transcriptsStorage` |
| C#, Go | `SafeguardsStorage`, `TranscriptsStorage` |

So the C# code sets `SafeguardsStorage` and `TranscriptsStorage` to one bucket. If the workspace carries traffic, customers' user profiles should be approved and their IDs sent beforehand, because Anthropic can refuse requests without an approved ID once EFS is on.